Most Claude Code worktrees need little manual cleanup, but one kind you always remove yourself: those created by a `claude -p --worktree` run. Because `-p` runs once and exits, no question about the worktree is ever asked. Delete each one with `git worktree remove <path>`. Should git decline on the grounds that the worktree is locked, run `git worktree unlock <path>` and then retry the removal.